**Q: Can I write one token script for all three of our Claude Desktop on 3P plugin marketplaces and branch on the marketplace name? Also, our token server sits behind a different proxy.**

Branching won't work. Claude Desktop runs a marketplace credential helper (the executable set in `credentialHelper`) with no arguments and doesn't tell it which marketplace it's running for. Use a separate helper for each credential.

As for the proxy, the executable receives `HTTPS_PROXY` and `HTTP_PROXY` values chosen for the marketplace's host. Since your token-issuing server needs another proxy, set that one inside the executable.